**Why a CMEK key came out with software protection**

If a Google Cloud KMS key created with gcloud for Claude's customer-managed encryption keys (CMEK) has software protection, the HSM flag was absent from `gcloud kms keys create`. The command below yields such a key:

```bash
gcloud kms keys create <your-key-name> \
  --project=<your-project-id> \
  --location=<region> \
  --keyring=<your-keyring-name> \
  --purpose=encryption \
  --labels=anthropic-org-<ORGANIZATION_UUID>=true
```

Anthropic's strong recommendation is HSM. To follow it, select HSM as the Protection level in the Google Cloud console or include `--protection-level=hsm` when creating the key.